Rosa runs a small online shop for ceramics and is weighing a change to how she markets it. She would like to hear how experienced people in product, growth and marketing would think about it, but she knows few of them personally.

SuperMe is a plugin listed in the Claude marketplace on claude.com that addresses this kind of need. According to its listing, SuperMe brings perspectives from top operator profiles across product, growth, and marketing. Its tagline reads "Think it through with the people who've done the work." Rosa's question falls under marketing, one of the three areas the listing names.

To use it, she can open the SuperMe page at claude.com/marketplace/plugins/superme and select "Add to Claude". The listing invites users to ask for advice, ideas, or feedback, so she can describe her plan and ask for any of the three.